Nadia had just taken over workspace administration at a furniture retailer, and the head of merchandising asked her for a list of every question the buyers had put to Claude in Slack that month. She clicked through Slack's menus and then the admin settings, looking for an inbox-style log.

She will not find one. Claude Tag, the version of Claude that works inside a team's Slack channels, has no page in Slack or in the organization's Claude Tag admin settings that shows admins the individual messages people send Claude. The admin views report other things: the analytics page covers spend, and the **Activity** page, open to Owners, lists scheduled work, memory files, and network events. To see what the buyers asked in a channel, Nadia can read that channel's threads, which every member of the channel can read, admins included.